**I'm writing my first Claude Code skill, and I'd like Claude not to have certain tools at all while that skill is running. Is there a way to take them away just for that skill?**

There is. Claude Code 2.1.152 let a skill set a field named `disallowed-tools` in its frontmatter, the metadata block at the top of the file. The field removes tools from the model while the skill is active. Slash commands gained the same ability in that release, so `disallowed-tools` can go in the frontmatter of either a skill or a slash command.